**Letting Claude see the screen and operate allowed apps**

For Claude to view a member's screen and work in apps that the member has allowed, a Claude Enterprise custom role has to grant the capability named Computer use, which is in beta. The places it applies are Claude Code (in Claude Desktop's Code tab, and in the terminal on a Mac) and Chat and Cowork unified, the new experience merging chat with Cowork. Because the rollout to organizations is gradual, a given organization may not have it yet.